Cursor's cloud agents, each of which runs in its own isolated virtual machine (VM), were behind more than 30% of Cursor's internal merged pull requests (PRs), according to the description of Alexi Robbins's Code with Claude session. The figure, written there as "30%+," refers to PRs merged internally at Cursor. Robbins is Head of Engineering for Cursor's async agents.